People who discuss their medical records with Claude may wonder whether the chats feed model training or resurface later. For conversations that use the HealthEx connector, available on Pro, Max, and Ultra in the United States, training is ruled out: Anthropic never trains its models on those chats. As for later conversations, memory is built to leave sensitive health data out of them, although a user's areas of concern are still taken into account.